A developer whose Claude API requests fail the preserved-thinking prefix check, which verifies that the conversation ahead of a replayed `thinking` block is unchanged, needs to learn what kind of edit occurred and where. The kind of edit is given by a `pattern` word such as `tool_set_changed` or `system_rerendered`, and that vocabulary is identical in the API's diagnosis header and in the migration workflow's diff script. The location comes from attribution lines like `system[i] changed at char N`, printed by that script, `prefix_diff.py`. Running it with `--scan` yields heuristic pointers to the code likely responsible.